Resolve, the Claude-based AI assistant from IFS Nexus Black, supports disaster response by assessing when storms could intensify and identifying which areas face the highest risk of disruption. Utility technicians are then directed to the highest-priority sites, and teams across different utilities are coordinated for a faster response. On-site, Resolve advises engineers on repairs based on image or video capture and automatically redirects essential parts.